**Q: For ages I've sent raw bytes with `client.post(..., body=b"...")` and ignored the deprecation warning. What's the right form in v1 of the Anthropic Python SDK?**

Put the bytes in `content=`. In v1, `body=` is always JSON-serialised, and raw payloads go through `content=`, which also accepts iterators for streaming uploads. The change covers the low-level request methods `client.get`, `client.post`, `client.put`, `client.patch` and `client.delete`.

```python
# Before (0.x)
client.post("/v1/example", body=b"raw payload", cast_to=httpx.Response)

# After (v1)
client.post("/v1/example", content=b"raw payload", cast_to=httpx2.Response)
```

The `cast_to` type changes as well, because v1 is built on `httpx2`, an API-compatible fork of `httpx`.